**First week with this, so apologies if it's basic. My app has been sending messages to Claude through our Google Cloud project (Anthropic managed), yet the audit log has no entries for them. What did I miss?**

Most likely Data Access logs are still off. Message requests to Claude Models on Google Cloud (Anthropic managed) are recorded in the Data Access type of Cloud Audit Logs, and that type is off by default.

Open your project's audit log settings and turn on Data Access logs for the `claude.googleapis.com` service. Select all the Data Access log types while you're there. Different routes use different types, so choosing only some of them leaves part of your requests unrecorded.